**I've never touched Claude Managed Agents. What does it actually do, and should I learn Anthropic's hosted version before trying the self-hosted one?**

Claude Managed Agents runs Claude as an autonomous agent. The working pattern has three steps: you define an agent, you start a session, and you trade events with the agent while it does its work. The core concepts to learn are agents, environments, sessions and events.

Prior use of the hosted service, meaning the service as Anthropic runs it, isn't required. You can begin directly with self-hosted Claude Managed Agents, the option in which you run the service and the sandboxes on your own infrastructure. Access to that option comes through your Anthropic account team.